**My progress panel shows a "tool" named `PreToolUse`. I assumed every `tool_progress` message in the TypeScript Agent SDK came from a tool call. Is this a bug?**

It isn't a bug, and that assumption no longer holds. On Agent SDK v0.3.323 or later, a long-running hook can also produce a heartbeat, meaning a `tool_progress` message with `heartbeat: true`. You can spot one because its `tool_use_id` begins with `hook-`. On these messages, `tool_name` holds the hook event name, such as `PreToolUse`, instead of the name of a tool.

```typescript
import { query } from "@anthropic-ai/claude-agent-sdk";

for await (const message of query({ prompt: "Hello" })) {
  if (
    message.type === "tool_progress" &&
    message.heartbeat &&
    message.tool_use_id.startsWith("hook-")
  ) {
    console.log("Hook still running:", message.tool_name);
  }
}
```